Applications that mix client tools with server tools have an additional task when they switch to `claude-opus-5-6`. Whichever Opus or Sonnet model they are leaving, they should examine the loop that handles tool use. The Claude Opus 5.6 migration checklist for the Messages API words this as checking your tool loop, and ties it to using both types of tools.